**Questions and answers: how Claude Duet relates to an existing Claude subscription**

Claude Duet is an app from Anthropic in which Claude works as a proactive agent. These answers describe the research preview as announced on October 21, 2026.

**Which subscribers is the preview for?**
It is for people with individual accounts on the Pro, Max, or Ultra plan.

**Does an eligible plan give access automatically?**
Access is by waitlist. Anthropic said that it starts in the US, with Pro, Max, and Ultra subscribers there.

**Is Duet a separate purchase?**
During the research preview, it is included in Pro, Max, and Ultra. That statement covers the preview period specifically.

**Does Duet come with its own usage allowance?**
For the length of the preview, Duet shares the usage limits of the plan it is included in. A Max subscriber, for instance, uses Duet within the Max plan's limits.

**What comes along from the Claude account?**
Three things carry over into Duet: the user's memory, the user's skills, and the user's connected apps.

**How do these links to the account fit together?**
The existing Claude account matters to Duet in three ways during the preview. Its type and plan determine eligibility, the plan sets the usage limits that Duet shares, and the account supplies the memory, skills, and connected apps that Duet carries over.